A backup product's support agent can start restores that run for minutes, sometimes several for one customer. For a status panel, its developer wants to ask the Claude API which restore calls are still outstanding, and assumes an overdue one will eventually be flagged.

The restores use async tools on the Claude Messages API, where each slow call is first answered with a `tool_result` marked `status: "running"`. The API offers neither the list nor the flag. It doesn't report which calls are running, it measures no timeout, and it reads a call's state only from the conversation in `messages`. A call counts as running until a `tool_result` without that status appears there for it.

The bookkeeping therefore belongs to the application. It records each `tool_use_id` that it answered with a running result, does the waiting itself, and sends each restore's result when that result is ready.